On the morning of a design review, the spec should already reflect last night's thread. Claude Cowork can do that refresh automatically: for example, every weekday at 8am it re-reads the #checkout-redesign channel and the project folder, runs the Design plugin's /design-handoff skill again, updates the spec file and lists the decisions that changed overnight. This is a scheduled task, created by asking Claude for one or by opening Scheduled in the sidebar.